**Q: We run Claude for M365 on Amazon Bedrock directly. Many staff sign in through Anthropic's Entra app for Outlook, but only some should spend on Bedrock. Can I split them?**

Yes, by moving Bedrock to a Microsoft Entra application that your organization owns. In a Bedrock direct deployment, the add-in assumes an AWS IAM role whose trust policy names Entra application IDs. Requiring assignment on Anthropic's application covers every sign-in through it, including Outlook's mailbox features, so it can't separate the two groups.

Register your own application, assign only the intended users, and require assignment there. The role is limited only when every application ID in its trust policy requires assignment. For that reason, the migration ends with removing Anthropic's application ID from both the trust policy and the identity provider's client ID list.